To control Claude Desktop's desktop extensions by computer instead of by account, an IT administrator uses a device management tool to install a setting on the machine. The setting is delivered through a macOS configuration profile or, on Windows, a registry entry under `HKEY_LOCAL_MACHINE`, and it affects every account that signs in there. If it turns off extensions or the directory that members install them from, it overrides what the organization settings allow. This kind of setting is called a device key.